**Q: I have an app idea and very little coding background. Which app builders show up on Anthropic's list of businesses using Claude?**

Lovable, Replit and Rork are among the app-building platforms filed under Coding tools in Anthropic's "Powered by Claude" directory. Lovable is an AI-powered development platform that helps teams build and deploy applications with code generation and automated workflows. Replit's listing says anyone, technical or non-technical, can build and deploy full-stack apps directly from the browser without any installation, setup or configuration. Rork is aimed at mobile: its listing says users can build a real mobile app using plain English and publish it to the App Store in three clicks.